# How to tell clients which scopes your MCP server needs

These steps apply to a protected Model Context Protocol (MCP) server on an HTTP-based transport, under version 2026-07-28 of the MCP authorization specification. A scope is a named permission that a client requests during authorization.

**1. Put `scope` in the challenge.** When a request has to be refused for lack of a token, your server SHOULD add a `scope` parameter to the `WWW-Authenticate` header, in the form that RFC 6750 Section 3 defines. The parameter states which scopes are required to access the resource:

```http
HTTP/1.1 401 Unauthorized
WWW-Authenticate: Bearer resource_metadata="https://mcp.example.com/.well-known/oauth-protected-resource",
                         scope="files:read"
```

Here `resource_metadata` is the URL of your Protected Resource Metadata document, through which the server advertises its authorization servers, and `scope` names the required permission, `files:read`. A client that reads this header knows at once what to ask for. That supports least privilege and keeps clients from requesting excessive permissions.

**2. Keep `scopes_supported` small.** This field of the Protected Resource Metadata document is intended to hold the minimal set of scopes needed for basic functionality. Clients request anything further incrementally through the step-up authorization flow, in which a client authorizes again after a scope challenge.

**3. Build scope sets consistently.** Servers SHOULD strive for consistency in how they construct scope sets. The obligation stops short of a full listing: if your server issues scopes dynamically, it is not required to surface every one of them through `scopes_supported`.